Workstations at a manufacturing plant cannot reach `downloads.claude.ai`, and engineers using Claude Desktop on 3P (third-party) find that a newer model shows no effort options. The administrator already runs an internal web server for software packages.

The key `modelCatalogUrl` ("Model catalog URL", a string, since version 2.110.0, not available in the Admin Console) gets Anthropic's model catalog, the data behind picker names, descriptions and effort options, from a mirror inside the network. The mirror must hold two Anthropic files unchanged: `https://downloads.claude.ai/model-catalog/v1/catalog.json` and its signature file.

```json
{"modelCatalogUrl": "https://mirror.example.com/claude/catalog.json"}
```

The app looks for the signature at the configured URL with `.raw-sig.json` added to the path, which here is `https://mirror.example.com/claude/catalog.json.raw-sig.json`. The URL should use `https://`, and the app does not follow redirects. An edited or re-signed copy is refused, and an invalid value turns the catalog fetch off.